**Q: My agent picks up new tools halfway through a conversation. When I edit the `tools` array, Claude's earlier thinking stops verifying. Is there a way around that?**

Yes. On the Claude API, use tool changes by value, a beta enabled with the header `inline-tools-2026-09-15`. On models with preserved thinking, a replayed `thinking` block is checked against the conversation that came before it, so rewriting material you already sent is the source of trouble.

The pattern has two parts. First, send `tools` on every request exactly as the first request sent it. Second, express each later change by appending one message with `role: "system"` to `messages`. Because you only ever append, nothing already sent shifts or changes, and the earlier thinking blocks continue to verify.